The move results from standalone Claude Design to Claude list each design system that couldn't move, with a short reason. Anyone who can edit the design system can fix problems with its files or size; someone who can't edit it should ask its owner. A design system the viewer can't open appears as "Private," with no name or owner, even for Owners, so people in the organization need to check their own design systems.